**My runner uses stop sequences, a forced tool choice and a structured output format. Do I have to strip those before compacting?**

No, the Anthropic Ruby SDK's beta tool runner does it for you. The API doesn't accept certain params together with `compaction`, so when `#compact_before_next_turn` (with the `compact-2026-09-04` beta) triggers the compaction request, the runner leaves these out:

- `context_management`
- `stop_sequences`
- a `tool_choice` that forces a tool (`any` or `tool`)
- the output format: `output_config[:format]`, also inside each entry of `fallbacks`, or the deprecated `output_format`

The omission applies to the compaction request alone. All of these settings are sent again on the requests that follow it.